**Q: We haven't entered our burden rate. I assume quote-build in Claude for Manufacturing fills in something reasonable so we still get a price?**

No. The quote-build skill in Anthropic's Claude for Manufacturing plugin tells Claude never to substitute a plausible rate. When a required rate such as labor or burden is not supplied, Claude is to build the cost up to that point, then name exactly which rate is missing and which cost lines it blocks.

The rule on prices is explicit: "No job-quantity total and no unit price for this job may appear while a required rate is unset — not from standard cost, not from price history, not as a ballpark." With your burden rate unset, expect a partial cost buildup and a named gap.